Students in an evening coding course each build a trivia-question generator on Claude, in Python, Ruby, PHP or C#. The instructor wants everyone to see their requests printed in the terminal without signing up for a monitoring service. None of the starter projects include tracing libraries.

The Anthropic SDK's OpenTelemetry tracing suits the exercise. The SDK emits a span, a record of one operation, for each request it sends, and a console exporter prints it. In these four languages, an application that doesn't use the OpenTelemetry SDK yet needs one extra package beyond the latest Anthropic SDK:

```bash
# Python
pip install opentelemetry-sdk

# Ruby
bundle add opentelemetry-sdk

# PHP
composer require open-telemetry/sdk

# C#
dotnet add package OpenTelemetry.Exporter.Console
```

Each student then registers a tracer provider, the object that creates spans and passes them to the exporter, before the first call to be traced.